**Kuliko AI: A Study Plugin for Claude**

Kuliko AI is a partner plugin in the Claude marketplace, where it carries the tagline "Your Learning Companion." It connects a user's Kuliko study library to Claude. The learner's own notes, PDFs, slides and documents can then be turned into four kinds of study aid: flashcards, quizzes, summaries and mind maps.

The listing opens with the line "AI made answers easy. Kuliko helps you stay ready." Its closing argument is that "Finding an answer isn't the same as being ready." Kuliko says that it aims at real understanding rather than memorized answers, and it describes its AI as "designed for mastery—not shortcuts." According to Kuliko, the product is built on learning science such as spaced repetition (reviewing material at intervals over time) and active recall (retrieving an answer from memory instead of rereading it).

The intended users are people getting ready for exams, interviews, presentations and certifications. Kuliko says that the product suits both small and large goals, from reviewing a single chapter to mastering an entire course.

Kuliko makes three claims about personalization: the product adapts to the user's learning, tracks progress, and helps the user focus on what to practice next. It also makes a claim about continuity. Every subject is organized in one study library, and subjects, study materials and progress stay connected to the user's Kuliko account, so that they are "always available wherever you learn."